A hobbyist is connecting the computer toolset of the Claude Messages API to his own virtual machine, and he must translate keystroke strings into real key presses. He is unsure how shortcuts are written and whether capitalization matters. For the `key` action, modifiers are combined with a key using "+", as in "ctrl+s", "alt+Tab" and "ctrl+shift+Escape". The string goes in the `text` field of `ComputerKeyInput`:

```json
{"text": "ctrl+shift+Escape"}
```

Key names are case-insensitive, so "Tab" and "tab" name the same key. Supported common names include "Return", "Tab", "Escape", "Up", "Down", "Left", "Right", "Home", "End", "Page_Up", "Page_Down", "Delete" and "BackSpace". His translator splits on "+", compares names without regard to case, and keeps the underscore in "Page_Up" and "Page_Down".